**How to reconnect to a Managed Agents event stream in Python**

A Claude Managed Agents session delivers live events over a Server-Sent Events (SSE) stream, and that stream has no replay. When an httpx read timeout or a network blip drops the connection, the new connection carries only events emitted after it opened. Whatever happened in the gap is gone from the stream.

The fix is the consolidation pattern: overlap the stream with a history fetch and remove duplicates by event ID. Run it on every connect, including the first. With the Python SDK's beta sessions API:

```python
def connect_with_consolidation(client, session_id):
    # 1. Open the SSE stream first
    stream = client.beta.sessions.events.stream(session_id=session_id)

    # 2. Fetch history to cover any gap
    history = client.beta.sessions.events.list(
        session_id=session_id,
    )

    # 3. Yield history first, then stream - dedupe by event.id
    seen = set()
    for ev in history:
        if not ev.processed_at:
            continue  # still queued: the stream sends it once it's processed
        seen.add(ev.id)
        yield ev
    for ev in stream:
        if ev.id not in seen:
            seen.add(ev.id)
            yield ev
```

1. Open the stream before listing history, so that the two overlap.
2. Yield history events first and record each ID in `seen`.
3. Skip any history event without `processed_at`, and keep its ID out of `seen`. That event is still queued, and the stream sends it once it is processed.
4. Yield a stream event only if its ID is new, then record that ID as well.

An event that shows up in both the history and the stream reaches the caller once.